**Before and after Respiro: Kostiantyn Vlasenko's work compared**

Kostiantyn Vlasenko is a Kyiv-based project manager at Mythical Games who had a decade of experience when he built the stress management app Respiro. He used Claude Code and had no team and no programming experience. Anthropic's May 1, 2026 profile describes how his work differed before and after the project.

| | Before Respiro | During and after Respiro |
|---|---|---|
| Code | He had never shipped a line of code until February 2026, when he decided to build a project for the Built With Opus 4.6 Claude Code Hackathon. | He began committing code releases and shipping features in his day job. |
| Use of Claude | He automated work tasks such as Jira updates and posting meeting notes in Slack, and had only recently started using the Claude Code CLI. | He used Claude to research how agent systems work and which Apple APIs could feed his stress-detection logic. |
| Who he managed | He managed real people. | He also directed agents, including a TCA architect agent, a Swift developer agent, a Metal specialist and a code reviewer. |

Claude helped him build that multi-agent architecture, and the agents all ran in parallel across different modules. Vlasenko found his project management background more important than coding skills. "I have a lot of experience managing real people," he said. "I realized this was the same thing, only managing agents inside my IDE."

He shared his Claude folder and workflows with the engineering team at Mythical Games, and as a result the company had a small internal team delivering work entirely through Claude as of May 1, 2026. The transition was not frictionless. Vlasenko observed that some engineers found it hard to give up completely controlling every line of code.